**Walkthrough: one work item, seen by a worker and by an observer**

An environment on Claude Platform on AWS can have work items that a self-hosted sandbox worker picks up and handles. Following the calls around a single item shows where two AWS IAM actions divide the routes.

The worker's calls all need `aws-external-anthropic:ProcessEnvironmentWork`:

```text
GET  /v1/environments/{id}/work/poll                 poll for work
POST /v1/environments/{id}/work/{work_id}/ack        acknowledge the item
POST /v1/environments/{id}/work/{work_id}/heartbeat  send a heartbeat
POST /v1/environments/{id}/work/{work_id}            post results
POST /v1/environments/{id}/work/{work_id}/stop       stop the item
```

The `AnthropicSelfHostedEnvironmentAccess` managed policy includes this action. Give the action only to principals that run self-hosted environment workers.

Meanwhile an engineer watches from a dashboard. She finds the environment with `GET /v1/environments`, authorized by `ListEnvironments`. Her remaining calls need `GetEnvironment`:

```text
GET /v1/environments/{id}
GET /v1/environments/{id}/work
GET /v1/environments/{id}/work/{work_id}
GET /v1/environments/{id}/work/stats
```

Two details are easy to miss. The path `/v1/environments/{id}/work/{work_id}` appears in both lists: the `GET` is a read under `GetEnvironment`, and the `POST` is a worker call under `ProcessEnvironmentWork`. The poll route uses `GET` as well, yet it belongs to the worker action, so the engineer's two read actions do not let her poll.

To cut off a worker principal, write a deny that names `ProcessEnvironmentWork`. The wildcards `Create*`, `Update*`, `Delete*` and `Archive*` do not match it, so the polling, acknowledging, heartbeat, result and stop calls survive a deny built from those patterns.